**Q: My reading of the claude-tag-plugins contributor agreement is that if I later learn one of my representations is inaccurate, even slightly, I have to tell Anthropic. Correct?**

That reading is right. In Section 8 (Notification) of the Individual Contributor License Agreement v2.2 for the claude-tag-plugins GitHub project, you agree to notify Anthropic, PBC of any facts or circumstances you become aware of that would make your representations inaccurate "in any respect", so small inaccuracies count too. The representations are the statements you make in the agreement, such as being legally entitled to grant the license (Section 4) and each Contribution you submit being your original creation (Section 5). If you learned something that undercut either statement, Section 8 has you report it to Anthropic, PBC.